Two engineers at an agricultural software company have argued for a week over which single way of organizing their AI agents should govern the whole product. Their manager, Kwame, suspects the argument rests on a false choice.

Anthropic's post on multi-agent coordination patterns, published April 10, 2026, supports him. It describes five patterns: generator-verifier (one agent produces, another checks), orchestrator-subagent (a coordinator dispatches bounded subtasks), agent teams (workers on independent, long-running subtasks), message bus (publish and subscribe to events) and shared state (a common store all agents read and write). The post says production systems often combine them, because "These patterns are building blocks, not mutually exclusive choices." Kwame can tell both engineers to examine each part of the product separately and use the pattern that fits that part, joining them where needed.